**How Claude Code keeps managed telemetry credentials away from a developer's collector**

An administrator's telemetry token could reach the wrong collector if a developer were able to keep their own endpoint while Claude Code attached the managed credentials. To prevent that, Claude Code v2.1.217 or later discards all developer-set OpenTelemetry endpoints at startup, both the generic `OTEL_EXPORTER_OTLP_ENDPOINT` and per-signal ones like `OTEL_EXPORTER_OTLP_METRICS_ENDPOINT`. Developer-set per-signal versions of the managed credential variable go too. The trigger is a managed settings entry for `OTEL_EXPORTER_OTLP_HEADERS`, `OTEL_EXPORTER_OTLP_CLIENT_KEY` or `OTEL_EXPORTER_OTLP_CLIENT_CERTIFICATE`. These aren't the rules to follow when a session exports to the collector of the Enterprise Admin Console.